Before installing anything, Tomasz, a freelance developer building a voice booking line for a chain of bike repair shops, wants to know what actually comes in the package. His project touches several areas at once: the wording the agent follows, the number customers dial, notifications to the shops' own system, and trial runs before launch.

The Vapi plugin in the Claude marketplace has two parts. One is the Vapi connector. The other is a group of skills, and its listing names nine subjects for them: assistants, prompts, tools, calls, squads, phone numbers, webhooks, structured outputs and simulations. Tomasz can set his list against those names, where prompts, phone numbers, webhooks and simulations line up with the four areas he has in mind. Connector and skills together serve the plugin's purpose of building, testing and managing Vapi voice AI agents from Claude.